**Choosing a fix in the Configuration Interaction Audit: a decision guide**

The Configuration Interaction Audit is stage 3 of the attack-surface-analysis skill in the Claude Security plugin for Claude Code. It looks for runtime options that are reasonable alone but dangerous together. Once such a combination is found, the audit gives Claude a ranked list of remedies.

*Can the combination be refused when the configuration loads?* This is the first choice: reject it at load with a clear error.

*Is a security option being rewritten during loading?* The second choice is to fix the normalization ordering so that the security option cannot be silently rewritten. Normalization here means loading code in which one option's value rewrites another's.

*Does one option depend on another?* The third choice is to make that dependency explicit, so that enabling one option requires the other, with a logged notice.

*Why not correct the values quietly?* The audit prefers rejection, on the grounds that "a silently corrected configuration is itself a surprise to the operator."

*What if the fix refuses something the program used to accept?* Fixes must not change behavior for any valid configuration. A fix that rejects a previously accepted configuration is a compatibility break. Claude is told to write it all the same and to mark it in the report as a break for the user to weigh.

*How is the fix delivered?* Each one is a patch file under the stage's `fixes/` directory and is reported as unverified. The user's checkout is never edited. If Claude writes a fix for a finding that is not confirmed, that fix takes the prefix given in SKILL.md and is counted nowhere.